# Decision guide: steering Claude Code during a session

Claude Code, Anthropic's agentic coding tool, gained several controls between versions 2.0.45 and 2.0.62. Each situation below points to one of them and to the release that introduced it.

**A plan is close but wrong.** Reject it and use the feedback input to tell Claude what to change. This input arrived in 2.0.57, the release that also added streaming message support to VSCode for real-time response display.

**A multiple-choice question appears.** Look at the top of the list. Version 2.0.62 added a "(Recommended)" indicator and moved the recommended option to first place.

**Tool permission requests should be decided by custom logic.** Write a `PermissionRequest` hook, which 2.0.45 added to approve or deny such requests automatically. A hook that must also process "always allow" suggestions and apply permission updates depends on 2.0.54, where that ability was enabled.

**MCP servers need switching on or off.** Version 2.0.60 enabled two commands for quickly toggling all servers:

```
/mcp enable [server-name]
/mcp disable [server-name]
```

In the same release, Fetch stopped summarizing content from pre-approved websites.

**Commit or PR bylines need different wording.** Use the `attribution` setting from 2.0.62, which customizes both. It deprecates `includeCoAuthoredBy`.